**Q: We're new to Claude's business plans, and I'm a bit nervous about billing. What happens when one of our heavy users needs more than their seat includes? Can the cost run away from us?**

Anthropic's August 20, 2025 announcement said that Claude seats on Team and Enterprise plans include enough usage for a typical workday. For times when a team needs more, admins can enable extra usage for individual users, which is charged at standard API rates. Admins also control the maximum amount each user can spend on extra usage. Anthropic described the arrangement as giving users flexibility while admins get predictable billing, and as a simple way to scale with Claude under centralized billing and management.